Credential checking is one of the exfiltration safeguards in Claude Platform's web fetch tool, which retrieves webpages and PDFs. When a URL appears to contain a credential, for example an API key or a password, Claude cannot fetch it. One exception exists: the fetch is possible if that credential appears in the system prompt or in the text of a user message. Residual exfiltration risk remains despite this safeguard.